A market-research product runs on Claude Managed Agents. Some jobs cost much more than expected, and the developer is about to shorten the agent's instructions and rewrite her own code, although she has not seen what consumes the tokens.

She should first check whether the agent starts workflow runs, the Managed Agents feature called dynamic workflows. With it, the agent writes a workflow, and that workflow starts the run's agents. Those agents spend tokens. The workflow therefore belongs in the cost profile, and it should be read before any change to the agent or to the application code.

Reading the workflow has a price of its own: it is a paid model call. This differs from a Usage and Cost Analytics API query, which is a report read and consumes no tokens. A coding assistant doing the review for her needs her approval before making that call.